Weekend maintenance on your private MCP servers calls for a temporary pause, while ending the project that used them calls for retirement. The difference decides what to do with the MCP tunnel, the Claude Platform research preview feature that routes traffic to those servers. One Claude Console action stops the tunnel from accepting connections immediately and cannot be undone afterward, so it serves the retirement case only. Leave it untouched for the maintenance weekend. That action is **Archive**.